**Comparing scope: four analyses in the Supermetrics plugin for Claude**

The Supermetrics Ads & Marketing Analytics plugin, listed in the Claude marketplace, includes several analyses that differ mainly in how much ground they cover. The descriptions below follow the plugin's listing.

| Name | Scope | Result |
|---|---|---|
| `ad-account-audit` | One ad account, reviewed once | Findings ranked by severity |
| `portfolio-analyst` | Many ad accounts or agency clients | A read-only health sweep in one pass |
| `briefing` | Ads, GA4, Search Console and store or CRM | A weekly cross-channel briefing |
| `amazon-ads` | Amazon Ads and Seller Central | Spend, sales, ACoS and ROAS reporting |

The narrowest in account terms is `ad-account-audit`, a one-off review run through Supermetrics. The account can be on Google Ads, Meta Ads, Microsoft Advertising, LinkedIn Ads, TikTok Ads or Snapchat. At the other end, `portfolio-analyst` is meant for someone who manages several clients or accounts and asks something like "how are all my accounts doing".

Where those two differ by number of accounts, `briefing` is defined by its weekly rhythm and its reach across channels. It names the one priority to fix this week, what is working and what to ignore. Its inputs include GA4 (Google Analytics 4) and a store or CRM (customer relationship management system).

`amazon-ads` stays with Amazon. It reports through Supermetrics on Sponsored Products, Sponsored Brands and Sponsored Display, broken down by campaign, keyword, search term and ASIN (Amazon's product identifier), and it adds Seller Central sales. ACoS stands for advertising cost of sales and ROAS for return on ad spend.